**A teammate merged a new skill into our repo this morning, but the Claude Managed Agents session I started yesterday doesn't have it. Bug?**

That is expected. Mounting a repo with a `github_repository` session resource loads the skills stored in its root `.claude/skills` directory, but discovery runs once per session, against the repository state checked out at session start. Yesterday's checkout didn't contain the skill.

Start a new session whose checkout includes the merge, and confirm that the skill sits in `.claude/skills` at the repository root. This loading also applies to cloud sandboxes only, so a self-hosted sandbox does not pick up skills this way.